# Worked example: a read-only rollout of the remote Microsoft 365 connector

Priya administers Claude Desktop on 3P. Her colleagues want Claude to summarize Outlook threads and find SharePoint files, and nobody has asked for it to send mail, so she plans a read-only rollout of Anthropic's hosted Microsoft 365 connector. She is a Cloud Application Administrator in the Microsoft Entra tenant, one of the two roles that can perform setup; the other is Global Administrator.

**Step 1, consent.** The consent screen for Anthropic's connector app shows write permissions, including `Mail.Send` and `Files.ReadWrite.All`, alongside the read permissions. Accepting approves everything listed for every user in the tenant, which would give all remote connector users write actions. Priya accepts and then revokes the write scopes before deploying anything. Limiting write actions to specific users would begin the same way.

**Step 2, registration.** She registers the desktop client app that Claude Desktop signs in as and records its Application (client) ID and the Directory (tenant) ID.

**Step 3, allowlisting.** Only tenant and client IDs on Anthropic's allowlist may call the connector service. Priya emails both IDs to her Anthropic representative, though a support ticket would also work. She plans for the typical two to three business days.

**Step 4, configuration.** In the Enterprise Admin Console she opens **Organization settings > Desktop 3P > Connectors**, selects **Add** under **Managed MCP servers**, picks **Microsoft 365** under **Remote templates**, and fills in the values. Selecting **Save changes** deploys the configuration. Had she used the in-app configuration window, she would still have needed her device-management tool to deploy it.

A colleague who tries the connector the next morning signs in successfully and then sees *Client application is not authorized for this resource*. That is the expected result until Anthropic updates the allowlist.